Imagine a job that tries to create `sales-toolkit` in a Claude Enterprise marketplace and learns the name is occupied. The holder could be the job's own previous attempt, so checking whether that upload was stored comes first. It could also be a colleague's unrelated plugin, which is why the ID in `details.plugin_id` should receive a new version only if it is the intended plugin. If it is not, or no ID was supplied, edit `name` in the manifest and upload again. The Plugins API reports this conflict on `POST /v1/organizations/plugins` as `409` `plugin_name_taken`.